Before lunch, a developer on a pottery-class booking assistant generated a viewing link for an agent run and left it unopened. Twenty minutes later the link was useless, although the command was still running in her shell.

The link came from the beta `ant` CLI command that serves the Console viewer for a Claude Managed Agents session:

```sh
ant beta:sessions connect <session-id> --web --no-browser
```

With `--web`, `ant` prints a URL and normally opens the browser; `--no-browser` skips the opening. The URL works a single time and only within two minutes, which explains the dead link. The local server is separate from that limit and runs until Ctrl+C.

The fix is to run the command again and open the new URL promptly. Once a tab has opened it, reloading that tab is fine. Viewing the session anywhere else requires another run of the command.